**Widening a rule breaks the jobs that use it**

So that a new analytics team can share it, an administrator at an e-learning company enables an existing Claude API access rule for all workspaces. The quiz-generation job, whose configuration is untouched, begins failing with `401 authentication_error`.

With Workload Identity Federation, a federation rule enabled for all workspaces, or for more than one, requires the token exchange to name a workspace. An exchange that omits `workspace_id` is denied, and the Claude Console's authentication history shows the reason `workspace_id_required`. The fix is to supply the `wrkspc_...` ID that the token should be scoped to:

- **SDK:** set the environment variable.
  ```bash
  export ANTHROPIC_WORKSPACE_ID=wrkspc_...
  ```
- **Raw request to `POST /v1/oauth/token`:** add the `workspace_id` body field.
- **`ant` CLI:** set `workspace_id` in a federation profile, then set `ANTHROPIC_PROFILE` to that profile's name.